**Within-row cost ordering in the model × effort grid**

Within-row cost ordering is the rule that, for a single Claude model tier, each higher effort notch costs more than the one below it. A row here means one tier in a grid whose columns are effort levels. The rule does not extend between rows. Measured cost bands for different tiers can overlap, so knowing that one tier ranks above another does not establish which of two cells is cheaper.